**My project folder isn't a git repo. Safe to dispatch several background sessions at it?**

Only if they won't touch the same files. In a git repository, Claude Code normally separates background sessions by moving each into its own git worktree before it edits. Outside a git repository, sessions write straight to the working directory and aren't isolated from each other, so avoid dispatching parallel sessions that edit the same files.

This applies whether you dispatch them from agent view (`claude agents`, research preview) or start them with `claude --bg`. The exception is a project under a different version control system where you have configured a `WorktreeCreate` hook, in which case Claude isolates edits the same way it does for git.